**After adding the "Finishing work" text, my Claude Fable 5.2 agent rarely asks permission, but it still sometimes prints a to-do list and ends. Did I paste it wrong?**

Probably not; Anthropic saw the same gap. It replayed recorded sessions from an agentic coding product at `medium` effort with a version of this persistence prompt. About half as many Claude Fable 5.2 sessions ended with unfinished work that could have been continued, and output tokens rose by about 30 percent. Most endings that asked permission or offered to continue went away, but endings that list what remains and then stop did not. Since the model asks less often with this text, keep a confirmation step of your own for risky or irreversible actions.